Letting Claude reach the web through members' own Chrome browsers during Claude Cowork takes two things in a Team or Enterprise organization. The extension has to be deployed to or installed in each user's browser, and the feature is governed at claude.ai/admin-settings/browser-extension. That page is Organization settings > Claude in Chrome, named after the extension it controls.